When the official Anthropic plugin marketplace is allowed by an organization's `strictKnownMarketplaces` policy but Claude Code never registered it on a machine, there are two remedies. Running `claude plugin marketplace add anthropics/claude-plugins-official` adds it by command. For registration without a manual step, for example on machines that earlier ran an interactive terminal session under a blocking policy, an administrator declares the marketplace in the `managed-settings.json` file that holds the allowlist, under the key `extraKnownMarketplaces`.